**Why matching `identity.anthropic.com` alone is unsafe**

An authorization server that accepts any assertion whose `iss` has the right host, or starts with the right prefix, admits users who belong to other customers. Only the path distinguishes one Claude issuer URL from another. The safe rule is to compare the whole URL as an exact string against the issuers trusted by the customer's workspace, and to finish that comparison ahead of any key fetch. In Enterprise Managed Auth for Claude connectors, offered on Team and Enterprise plans, this is the Issuer check.